Yuki has just taken over tooling for a mobile team. The previous admin left her a Sentry internal-integration token and a note reading "hook this up so Claude can read our errors in threads," with no steps attached.

The place to do it is the Sentry connector in Claude Tag:

1. Go to **Organization settings > Claude Tag > Claude's connectors** (https://claude.ai/admin-settings/claude-tag?access=connectors).
2. Click **Add** and select **Sentry**.
3. Fill in the connect form. **Claude's auth token** takes the API key from Sentry, and **Allowed websites** is preset to `sentry.io`; self-hosted Sentry uses your own hostname.
4. If the form offers the Sentry plugin, leave that box selected.
5. Click **Connect** to save the connector.

One caution applies before step 5. The first credential added for a service from this tab is on in every workspace and channel once saved, so Yuki should settle any narrower reach first.